A small business owner who has never used Claude, the AI assistant made by Anthropic, may wonder whether hands-on AI exercises will be hard to begin. Clear guidance accompanies every exercise for that reason, helping first-time users get going. This support for beginners is part of "AI Fluency for small businesses", a course offered on Claude Academy.